**`version` in Get Skill Version**

`version` is the string path parameter that tells Get Skill Version, an endpoint of the Claude API's beta Skills API, which skill version to return from `GET /v1/skills/{skill_id}/versions/{version}`. It accepts a version ID or the literal `latest`, which selects the skill's most recent version. There is one exception: a request that carries the `skills-2025-10-02` beta header addresses versions by their Unix epoch timestamp instead, for example "1759178010641129".